**Session budgets on a self-hosted Claude Managed Agents server**

Session budgets on a self-hosted Claude Managed Agents server are measured against the prices configured on that server. Out of the box, those prices are Anthropic's list prices as they stood for the release you installed. Two situations call for setting your own prices: you want a budget to count running time, or you want to apply a budget to a session that uses your own model ID.